**Q: Surely commissioner speeches are noise for everyone. Doesn't Anthropic's regulatory-legal plugin just treat them that way for every company?**

No, the plugin asks you. The `/regulatory-legal:cold-start-interview` skill in the claude-for-legal repository includes "a speech by a commissioner signaling priorities" among the examples it uses to set your materiality threshold, the filter that sorts developments into immediate alerts, the weekly digest, or nothing. The skill notes that companies calibrate materiality very differently, and it uses speeches to make the point. A company under a consent decree cares about speeches, while a company the agency has never heard of can ignore them. Your answer to that example goes into your own threshold.